**Q: We advertised a feature as "included" and now want to move it to a paid plan. I assume the product-legal launch review would treat that as a contract issue?**

That's right. In the Eight-Category Launch Review Framework, the default checklist of Anthropic's Product Counsel plugin (`product-legal`, in anthropics/claude-for-legal), a feature marketed as "included" moving to a paid tier is one of three common findings under contractual commitments, the category that looks for conflicts with customer-facing promises. The other two are a new feature that contradicts a restriction in the Terms of Service (ToS) and the SLA (service level agreement) implications of a new dependency. Whether your change rates "Needs work" or "Blocker" depends on the applicable jurisdictions, sector regimes and your company's calibration.